**Has Anthropic shut off `usage_report/messages`?**

*Someone called it legacy in a meeting, and our nightly curl job depends on it. Do I need to rewrite this tonight?*

No. The Admin API's older reports are legacy but still supported:

```
GET /v1/organizations/usage_report/messages
GET /v1/organizations/cost_report
```

Raw HTTP is in fact how they must be called, because neither is in Anthropic's SDKs. Your curl job already does it the right way, and searching `client.beta.organization` for these two reports won't turn up a method.

If you later want usage and cost data through an SDK, the Usage and Cost Analytics API is exposed as `.analytics.usage` and `.analytics.cost` under `client.beta.organization`. It serves both Claude Console and Claude Enterprise organizations.